**Decision guide: when StockPilot looks beyond the supplier score**

The `supplier-selection` skill in Anthropic's StockPilot workshop normally picks the supplier with the highest weighted score for price, lead time and reliability. These questions show when the skill applies and what can alter the result. All suppliers and warehouses named here are simulated for the workshop.

**Does the task call for the skill?** According to its description, the skill explains how to rank and pick a supplier for a SKU, and it should be loaded for any task that involves choosing a supplier, comparing quotes or creating a purchase order (PO).

**Has the `reorder-policy` skill flagged the order as expedite?** If so, Claude ignores the score. It picks the supplier with the lowest `lead_time_days` among those whose `min_order_qty` is less than or equal to the target order quantity.

**Does a supplier have a quirk that the catalog data omits?** The skill's override table covers such cases, and Claude applies it once the score has been computed. SUP-02 Alpine Wholesale is closed Dec 20 – Jan 3. SUP-09 Summit Source rejects POs below its minimum order quantity instead of rounding them up. SUP-07 Ridgecrest Imports has lead times sensitive to port congestion, so its stated lead should not be trusted for an urgent order. An override that changes the pick must be mentioned in the rationale.

**Which warehouse receives the goods?** The skill gives lead-time guidance for each warehouse. Because most suppliers ship from east-coast distribution centers, deliveries to WH-WEST (Reno) get +2 days on the catalog lead time, as a rule of thumb that holds unless a supplier note says otherwise.